Once a PDF has been uploaded with the Claude Files API, a C# request can refer to it by ID. The user turn carries a list of two blocks: one for the document and one for the instruction text. In the Anthropic C# SDK (12.41.0 or later for `client.Files`, no beta header), the ID comes from the upload's `FileMetadata`, named `meta` below, and goes into the `FileID` of a `FileDocumentSource` inside a `DocumentBlockParam`.

```csharp
var blocks = new List<ContentBlockParam>
{
    new DocumentBlockParam { Source = new FileDocumentSource { FileID = meta.ID } },
    new TextBlockParam { Text = "List the main points of this document." },
};

var message = await client.Messages.Create(new MessageCreateParams
{
    Model = "claude-opus-5-6",
    MaxTokens = 1024,
    Messages = [new UserMessageParam { Content = blocks }],
});
```